Pushwoosh ManyMoney, the Claude marketplace plugin that links an AI client to a Pushwoosh project, handles administration in addition to messaging work. It manages Pushwoosh apps, API tokens and access. It also manages integrations, and its listing gives Stripe, Meta, Segment and Shopify as examples of those.